**Quiet-agent reminder pattern: platform availability**

The quiet-agent reminder pattern, which prompts Claude for a progress update after several silent tool-calling steps, is in beta on every platform that supports it. Those platforms are the Claude API, Amazon Bedrock, Amazon Bedrock (bedrock-runtime), Claude Platform on AWS, Claude Models on Google Cloud (Anthropic managed), Claude Models on Google Cloud (Google managed) and Microsoft Foundry. On bedrock-runtime, the beta `thinking-display-updates-2026-08-18` goes in the `anthropic_beta` array of the request body.